New to his team, backend developer Samir needs one piece of information before he continues with his ticket: "where are the authentication endpoints located?" He expects the search to touch many files, and he has no use for their contents. He only wants the location.

This is the kind of task to delegate to a subagent in Claude Code. A subagent runs in parallel with the main agent and has its own, completely separate context window, the finite space for Claude's working memory. It does the searching and returns just a summary to the main agent.

Every file Claude reads takes up context space, so a search by the main agent would add those files to Samir's primary context. Delegation keeps that context clean for the ticket. The approach fits tasks where only the result is needed.